**I manage a product team and I'm curious what people in roles like mine at JPMorganChase actually do with Claude. Any concrete examples?**

Anthropic gave some on November 9, 2026, when it reported on JPMorganChase's rollout of Claude. Product teams at the firm were using Claude to turn requirements directly into engineering backlogs. Other teams used Claude Code for risk and controls assessments and for program planning. Anthropic framed these cases as the people closest to the business building with Claude as well.